An analytics engineer, Fatima, connected a server that offers her warehouse's table schemas to Claude Code, yet she still pastes schema definitions into the chat by hand.

Two built-in tools let Claude fetch them from the MCP (Model Context Protocol) server instead. `ListMcpResourcesTool` lists the resources exposed by connected MCP servers, so Claude can see which schemas the server offers. `ReadMcpResourceTool` then reads a specific MCP resource by its URI. Fatima can ask Claude to list the resources and read the one for the orders table. If she expects a dashboard page from the same server in the list and it is missing, the page may be an MCP Apps UI resource. Those are pages for a host application to render, and `ListMcpResourcesTool` excludes them.